**Identical `tool_addition` definitions have no effect**

A `tool_addition` block that repeats a by-value tool definition already sent in the conversation changes nothing, provided the definition is identical. The tool stays available as it was. This holds for the Claude Messages API under the `inline-tools-2026-09-15` beta header, and it makes resending safe, for example when a client retries. Note the contrast with a definition that differs: different content under the same name replaces the earlier definition from that position onward.